Mei would like to run a Model Context Protocol (MCP) group but has been holding back because she is not a Maintainer. She assumes she must earn that role first, and she is unsure how merges would work without it.

Leading an MCP working group or interest group does not require Maintainer status. A Lead, called a Facilitator in an interest group, does need at least Member status. The work also helps her toward the role she thought came first, because leading a group counts toward advancement to Maintainer. One limit applies in the meantime: a Lead or Facilitator who is not a Maintainer works with a Maintainer for merge decisions. Mei can put herself forward with Member status and pair with a Maintainer whenever something needs a merge decision.